**Okay, I've finished a draft of my Claude prompt and I'm honestly not sure what people normally do next. Ship it? Fiddle with it? What are my choices?**

Developers typically have three paths after drafting a prompt for Claude:

1. Test it once and decide it's good enough.
2. Test it a few times and tweak it to handle a corner case or two.
3. Run it through an evaluation pipeline that scores it, then iterate on the prompt based on objective metrics.

The first risks breaking in production on unexpected inputs. The second is better, but users will still do things you haven't considered. The third takes more work and cost, and it gives you much more confidence in the prompt's reliability.